A game studio's scripting assistant was written with a fixed token allowance for reasoning and custom randomness settings for livelier output. The developer points it at Claude Sonnet 5, an earlier Sonnet with near-Opus quality on coding and agentic work, and the old request body stops working.

Both settings have to go. Manual `budget_tokens`, the fixed thinking allowance, is removed on Claude Sonnet 5. Non-default sampling parameters are rejected, and on API version `2026-10-21` any value is rejected, so those fields should be deleted from the request.

Thinking remains available without the budget: Claude Sonnet 5 runs adaptive thinking when `thinking` is omitted. For tuning, the assistant can use `effort`, which on Claude Sonnet 5 supports `low`, `medium`, `high`, `xhigh` and `max`.